The events manager at a conference venue, Helen, wants an assistant that answers questions about room bookings and passes catering requests to the right place. Her company uses Voiceflow. She can explain the result she wants, but she doesn't know how the pieces should be arranged.

In the Voiceflow plugin for Claude, the skill for this job is `voiceflow-build`. It is for building or extending Voiceflow agents and playbooks, choosing the right architecture, and connecting routing and tools. Helen's uncertainty about arrangement is an architecture question, and sending catering requests onward involves routing.

Order matters here. The plugin's listing on claude.com says of this skill: "Use after the user describes what they want to build." Helen's first step is to tell Claude what the assistant should do. The same skill applies later if she extends the agent.